**What the Frontend Design plugin's code contains**

The Frontend Design plugin (`frontend-design`), maintained by Anthropic in the `claude-plugins-official` GitHub repository, creates production-ready code, according to its README. Four qualities are listed for that code. The first is bold aesthetic choices. The second is distinctive typography and color palettes. The third is high-impact animations and visual details, and the fourth is context-aware implementation. The list appears under the README's heading "What It Does".